New customers of a small accounting app sign up and then drift away before trying anything useful. The product manager wants a series of welcome emails but is unsure how many to send or in what order.

The onboarding template in the email-sequence skill of Anthropic's Marketing plugin recommends 5-7 emails over 14-21 days. It opens with a welcome that sets expectations, followed by a quick win to demonstrate value. A core feature deep dive comes next, then an advanced feature or integration. The later emails cover social proof and community, and then a check-in with a feedback request. The sequence ends with an upgrade prompt or next steps.

In this order, the upgrade request arrives only after value has been shown. The template is a starting framework, so when the manager runs `/email-sequence`, the skill has Claude adapt its length and content to her goal and audience.